**Q: Does nCino Mortgage Admin MCP handle partners too, or only loan officers and team members?**

Partners are covered as well. nCino Mortgage Admin MCP, the Claude marketplace plugin for managing nCino Mortgage users and org structure from Claude, lists partner tools that include these four:

```
ncino_mortgage_create_partner
ncino_mortgage_get_partner
ncino_mortgage_disable_partner
ncino_mortgage_enable_partner
```

Their names pair the word `partner` with the verbs create, get, disable and enable. All four carry the `ncino_mortgage_` prefix that the plugin's other listed tools share, and those verbs match ones used in its loan officer and team member tools.